**Silence is the normal result**

Most channel messages draw no response from Claude Tag, and this is particularly true where no one has yet said what kinds of messages it should answer. When Claude does act, it may offer help, post a brief threaded reply, open a working session in the message's thread, or pass the message to work it already has underway. Those four actions plus doing nothing are the five possible outcomes of the default **Respond automatically** option.